**Q: Checking my reading: if Claude for Manufacturing's `daily-production-report` skill has no scheduling data at all, it's meant to tell me why there's no suggested move and not just leave that part blank?**

Correct. When neither the schedule export nor routing or changeover data is available, the skill reports the exception along with its impact on commitments and proposes no move. The report also says that the move was not proposed because the schedule data was not available.

The skill's `reschedule-scope.md` file singles this case out as the important one and ties it to the plugin's shared file `absent-is-not-zero.md`. The skill does not silently omit the proposal, because a silent omission reads as "nothing needed to move."